**No hand-written refresh loop for federated Claude API access**

Posting an Entra token to `/v1/oauth/token` and repeating the exchange as the Anthropic access token ages are jobs the Anthropic SDK can take over from an Azure workload. The application only supplies the identity token, and if the option accepts a provider, each refresh invokes it anew. Python calls the option `identity_token_provider`. TypeScript uses `identityTokenProvider`, PHP `identityProvider`, C# `IdentityTokenProvider`, Go `option.WithFederationTokenProvider()`, Java `IdentityTokenConfig`, and Rust `.identity_token()`.